A founder who already uses Claude for everyday work is about to hire her first dozen employees and wonders whether pay data can be brought into the same conversation instead of living in another browser tab. Browsing the Claude marketplace, she finds a listing called Ravio, which carries the tagline "Compensation data you can trust, directly in Claude."

The piece that does the work is the Ravio MCP, the connection that links Claude to Ravio's compensation data. The listing page at claude.com/marketplace/plugins/ravio-mcp has an "Add to Claude" link, which opens in a new tab. Before she relies on it, she should check one condition: the Ravio MCP requires an Admin, HR, Market Analyst, or Recruiter role on a paid Ravio plan.